The `[usage]` line is a dim status line that the agent in Anthropic's computer-use-best-practices quickstart (claude-quickstarts repository) prints on every turn of its loop. It reports that turn's token counts under the labels `in`, `cache_read` and `out`, then prompt-cache efficiency as a percentage labelled `cache_eff`, and finally a time in seconds. Its shape is:

```
[usage] in=… cache_read=… out=… | cache_eff=…% | 12.3s
```